**We signed a BAA with Anthropic, so I assume patient data is fine in a workspace with Enterprise Frontier Safeguards turned on?**

No. Enterprise Frontier Safeguards (EFS, in beta) is not a HIPAA-eligible service, and your Business Associate Agreement (BAA) doesn't cover it. Do not send protected health information (PHI) to any workspace that uses EFS.

The restriction also affects who gets access. On Claude Platform, accepting the terms grants EFS access only to organizations that don't process PHI. Holding a BAA with Anthropic leaves that rule unchanged. Your PHI workloads have to run in an organization that doesn't get EFS.